**Why do RAG embeddings all get scaled to length 1, and do I need to code that myself?**

That scaling is called normalization, and typically you don't have to write it, because the embedding API handles it automatically. In a retrieval-augmented generation (RAG) pipeline for Claude, each embedding vector is normalized to a magnitude of 1.0 before it is stored in the vector database.

Two-number vectors from an imaginary embedding model show the effect. The embedding `[0.97, 0.34]` becomes `[0.944, 0.331]`, and `[0.30, 0.97]` becomes `[0.295, 0.955]`. Plot the normalized pairs and each point lies exactly on the edge of a unit circle, a circle with radius 1. Even when your embedding API does the work, it is important to know that this step happens.